A developer at a genealogy society is asked to help keep a local archive of the group's online talks. Looking through token permissions, she sees separate entries for streaming, recording and archiving and wants the right one.

The classic OAuth scopes reference in the Zoom plugin for Claude, drawn from Zoom's developer documentation, lists `meeting_token:read:admin:local_archiving` with the description "View local archiving meeting token information". A scope is a permission the app requests, and this one is associated with the API Get a meeting's archive token for local archiving. It differs from the local recording scopes, whose API is Get a meeting's join token for local recording. Live streaming and local recording each appear among the meeting token scopes with both an admin and a non-admin name, while local archiving appears there only in the admin form. She should request `meeting_token:read:admin:local_archiving`.